**Q: The CMD install line for Claude Code dies with `CRYPT_E_REVOCATION_OFFLINE`. Do I need to open `install.cmd` and patch every curl call inside it?**

You don't need to edit the script. When the failing command is the `curl` that downloads `install.cmd` on Windows, with either `CRYPT_E_REVOCATION_OFFLINE` or `CRYPT_E_NO_REVOCATION_CHECK`, run it again from a Command Prompt with `--ssl-revoke-best-effort` added:

```batch
curl --ssl-revoke-best-effort -fsSL https://claude.ai/install.cmd -o install.cmd && install.cmd && del install.cmd
```

Only the command you type needs the flag. If the Claude Code install script's own downloads run into those same two errors, the script automatically tries them again with best-effort revocation checking, which tolerates a revocation server it can't reach.